**Why an archived tunnel is missing from a Terraform listing**

An archived tunnel does not show up by default when the Anthropic Terraform provider (public beta) lists tunnels. Archived entries are left out of the read-only `items` results unless the configuration asks for them. The switch is a Boolean that defaults to false, named `include_archived`, on the `anthropic_beta_tunnels` data source. In this example the first block omits archived tunnels and the second includes them.

```hcl
data "anthropic_beta_tunnels" "unarchived" {}

data "anthropic_beta_tunnels" "everything" {
  include_archived = true
}
```